**What do I need set up before I start an Android app on the Zoom Video SDK?**

Four things, according to the Android Video SDK skill in the Zoom plugin, a partner-built Claude plugin from Anthropic's knowledge-work-plugins repository. You need Android Studio with a supported Gradle/AGP stack, and you need the Video SDK Android package, which is the file `mobilertc.aar`. A backend token endpoint for Video SDK JWT generation is also required, since session authentication uses a token that the server generates. The last item is a camera and microphone permissions flow, including runtime handling of those permissions. One of the four prerequisites, the token endpoint, lives outside the Android project, so plan for server work as well as app work.